Hana, a graduate student, has an empty folder for a new data-cleaning tool and wants a structured assistant to plan and build it with her. A labmate mentioned Anthropic's Feature Development Plugin (feature-dev), and she wants to know whether her setup qualifies.

The plugin's README lists three requirements. Claude Code must be installed. The project must be a Git repository, which the plugin needs for code review. And the project must already have a codebase, because the `/feature-dev` workflow assumes there is existing code to learn from; its second phase sends `code-explorer` agents, which trace how current features work, to study that code.

Hana's empty folder fails the third requirement. Her lab's established analysis pipeline, already tracked in Git, would meet it once Claude Code is installed, so a new feature there is a suitable job.